`something already exists at the memory store's path` is a worker log message in Claude Managed Agents self-hosted sandboxes, where the SDK `EnvironmentWorker` (Python, TypeScript, Go) downloads each memory store to `/mnt/memory/<store-name>/`. The thing occupying the path is a directory left over from a worker that was killed. Removing the directory named in the message fixes the error. That removal has a cost: edits inside the directory that had not yet synced to the memory store are lost.